A schema meant for Claude's structured outputs may contain constraints that the API doesn't support. In Python, those constraints can be relocated into field descriptions ahead of the request, with the resulting schema handed back for any further edits. `client.messages.parse()` doesn't serve this purpose, since it sends the schema rather than returning it. The function for the job is `transform_schema()` from the `anthropic` package, which takes a Pydantic model as well as a plain schema.

```python
from anthropic import transform_schema

schema = transform_schema(raw_schema)
output_config = {"format": {"type": "json_schema", "schema": schema}}
```